**`--profile` applies to a single command**

`--profile` selects a named profile for the one `ant` command it is attached to. In the latest version of `ant`, the Claude API's command-line tool, that profile takes precedence over both the `ANTHROPIC_API_KEY` and `ANTHROPIC_AUTH_TOKEN` environment variables. The profile name below, `staging`, is only an example.

```bash
ant models list --profile staging
```